`input_transformations`, the Claude Messages API field that reports dropped or mismatched thinking blocks (beta header `thinking-binding-controls-2026-08-01`), has an open set of values. Later checks add new ones, so code reading it should ignore any entry with an unrecognized `type` or `reason`. This Python filter works on a parsed JSON response `body`:

```python
TYPES = {"thinking_dropped", "thinking_mismatch_allowed"}
REASONS = {"prefix_binding_mismatch", "model_binding_mismatch", "organization_binding_mismatch"}

entries = [e for e in body.get("input_transformations", [])
           if e.get("type") in TYPES and e.get("reason") in REASONS]
```